An online cooking school is comparing two models for its lesson write-ups. Half of the requests go to Claude Opus 5.5 and half to Claude Opus 5.6, all with `speed: "fast"`. The capacity sheet gives each model its own row, on the assumption that two models mean two allowances.

For fast mode, the premium-priced option with up to 2.5x higher output tokens per second, the sheet needs a single row. Claude Opus 5.6 and Claude Opus 5.5 share one fast mode rate limit on platforms where both have fast mode. Tokens used by either half of the comparison count against the same limit, and exceeding it returns a `429` error with a `retry-after` header.

Claude Opus 5.6 has fast mode on Claude Models on Google Cloud (Anthropic managed) and Claude Models on Google Cloud (Google managed). On the Google managed platform, Google Cloud manages rate limits and quotas.